`Example.split` assigns a test case to a data split in hillclimb state schema v2, the `state.json` format of the claude-api skill's eval reports. It is optional and takes exactly one of three strings: `"train"`, `"val"` or `"test"`. Its neighbor `meta`, also optional, is an object for arbitrary sidecar data with keys of the adapter's choosing.

```ts
split?: "train" | "val" | "test",
meta?:  { [k]: any },
```

A spelling such as `"validation"` falls outside the type.